Claude Managed Agents expanded on Claude Platform on AWS on May 29, 2026, when three capabilities became available there: webhooks, multiagent orchestration, and self-hosted sandboxes, which are an alternative to running tool execution in Anthropic's infrastructure. Because Claude Platform on AWS authenticates with IAM, the release also came with new IAM actions and a managed policy called `AnthropicSelfHostedEnvironmentAccess`.